Three weeks after adding his own encryption key to the workspace behind a pet-adoption listing writer, a developer changes his mind and wants that workspace to stop keeping data, as it did before. He can't switch retention off and suspects a permissions problem.

This is how customer-managed encryption keys (CMEK) work on Claude Platform. A key encrypts stored data, so it needs a workspace that retains data, and once the key is attached, retention can't be turned off for that workspace.

The route back has two steps. First, he creates a new workspace that doesn't retain data. Second, he moves the listing writer's traffic to it. He should leave the key off the new workspace if it uses legacy zero data retention (Legacy ZDR), since Legacy ZDR and CMEK can't share a Claude Platform workspace.